Seconds after applying a proxy change, an engineer on a concert-ticketing platform picks the first pod in sight and gets ready to test it. The platform's MCP tunnel in Claude Enterprise is installed with Helm, and the change gives the tunnel client an HTTP forward proxy's address.

Both the timing and the sample are wrong. The forward proxy check starts only when the rollout has ended and this listing shows no old pod:

```bash
kubectl -n mcp-tunnel get pods -l app.kubernetes.io/component=gateway
```

Next, the tunnel client's `doctor` command, which shows how the client connects to Anthropic, runs on each listed pod, with its name replacing `<pod>`:

```bash
kubectl -n mcp-tunnel exec <pod> -c tunnel-client -- \
  /tunnel-client doctor --config /etc/tunnel-client/config/tunnel-client-config.yaml
```

An install named something other than `mcp-tunnel` uses its own name. The direct route to Anthropic stays open until the check passes.